**Incident write-up: a contract-drafting tool that failed after a limit change (Claude API, Python SDK)**

*What happened.* In this example scenario, a drafting tool called `claude-opus-5-6` through `client.messages.create()` without streaming. An engineer raised `max_tokens` to a large value so that longer drafts would fit, and the calls began to raise `ValueError`.

*Cause.* The exception came from a guard in the Python SDK. The SDK estimates how long a non-streaming request will run and refuses it when the estimate exceeds about 10 minutes. The reason is that idle connections drop. A large `max_tokens` pushed the estimate over that line.

*Options considered.* The guard is suppressed by passing `stream=True` to `messages.create()`, by switching to `messages.stream()`, or by explicitly overriding `timeout` on a request that stays non-streaming.

*Resolution.* The tool never shows text as it is generated, and the engineer had assumed that this ruled out streaming. Streaming is the recommended default even in that case, because `get_final_message()` returns the complete response and gives timeout protection with no event handling:

```python
with client.messages.stream(
    model="claude-opus-5-6",
    max_tokens=64000,
    messages=[{"role": "user", "content": brief}]
) as stream:
    draft = stream.get_final_message()
```

Here `client` is the SDK client and `brief` is the text describing the contract.

*Follow-up actions.* The team agreed that new Claude API calls stream unless there is a reason to do otherwise. It also scheduled a review of timeouts, since streaming code should still set timeouts appropriate for its application.